`java.io.ByteArrayInputStream` presents a byte array as an `InputStream`, which suits the `value(...)` method of `MultipartField.<InputStream>builder()` in the Anthropic Java SDK. `MultipartField` is the class through which SDK methods accept files. With `.filename("document.txt")` and `.contentType("text/plain")` added, in-memory bytes are uploaded to the Claude API as a plain text file, and the call returns a `FileMetadata`.

```java
FileUploadParams params = FileUploadParams.builder()
    .file(
        MultipartField.<InputStream>builder()
            .value(new ByteArrayInputStream("content".getBytes()))
            .filename("document.txt")
            .contentType("text/plain")
            .build()
    )
    .build();

FileMetadata fileMetadata = client.files().upload(params);
```